Park rangers and highway planners in the same state each have an internal Claude Platform assistant, one run by the parks agency and one by the transportation agency. A developer who came from a private retailer remembers a single filing covering every division there and proposes the same shortcut.

His memory is right for companies. An Enterprise Frontier Safeguards (EFS) application is made once for the whole company, normally from the organization where EFS or the data retention exemption will be used. A company that serves customers from a separate organization applies from that one instead. On Claude Platform, the company's other Claude organizations can be linked after approval.

Government is the exception: each government agency applies separately. The parks agency and the transportation agency therefore submit one application apiece for the beta program through the Verification Portal, Anthropic's site for applying to programs.